After swapping credentials on the connection between Claude and a game studio's build tracker, a tools programmer wants the old token switched off. He does not know where that control lives or which colleague to ask.

The connection is an MCP tunnel in Claude Enterprise, and each tunnel has its own page in claude.ai. An Owner or the Primary Owner of the organization opens that page from **Organization settings > Tunnels**, at https://claude.ai/admin-settings/tunnels.

On the tunnel's page, every connect token and every certificate authority (CA) has a three-dot menu, and **Revoke** is inside it. The programmer asks an Owner to find the old connect token, open its menu and choose **Revoke**. He confirms first that the new token is already deployed, because the replacement should be in place before the old credential is revoked.